**I'm new to this and want to file my access requests up front. What has to be in place before I connect Okta to the Claude API with Workload Identity Federation?**

Check three things. Your Okta organization needs API Access Management enabled, because custom authorization servers require it and federation works only with a custom authorization server. In the Claude Console, you need permission to create service accounts, federation issuers and federation rules for your Anthropic organization. Finally, the workload must be able to request a token from Okta's `/v1/token` endpoint and reach `api.anthropic.com`.

You should also be familiar with those three Anthropic resources. The issuer registers your Okta authorization server, the rule says which tokens match, and the service account is the rule's target.